A Managed Agents session has no resource type in the Anthropic Terraform provider (`anthropics/anthropic`), so you can't declare one in a configuration. The configuration outputs the values that a session needs, and you pass them to the SDK's method for creating a session. If sessions should start on a schedule, a scheduled deployment is the feature to use.